**Code review: listing idle and terminated threads on Google Cloud**

A teammate submitted this call to List Session Threads, a beta endpoint of Claude Managed Agents, on Google Cloud (Anthropic managed):

```bash
BASE=https://claude.googleapis.com/v1/projects/$ANTHROPIC_GOOGLE_CLOUD_PROJECT/locations/global/workspaces/$ANTHROPIC_GOOGLE_CLOUD_WORKSPACE_ID/invoke
curl -G $BASE/v1/sessions/$SESSION_ID/threads \
    -d 'limit=5000' \
    -d 'statuses[]=idle,terminated' \
    -d 'page=2' \
    -H 'anthropic-version: 2026-10-21' \
    -H 'anthropic-beta: managed-agents-2026-04-01' \
    -H "Authorization: Bearer $ANTHROPIC_API_KEY"
```

**URL and version headers.** These are correct. The project, the `global` location and the workspace sit in the path ahead of `/invoke/v1/sessions/...`.

**Authentication.** The token is wrong for this platform. On Google Cloud the bearer token comes from `gcloud auth application-default print-access-token`.

**`limit=5000`.** This exceeds the maximum of 1000. The parameter is an optional int32 for the most results per page, and its default is already 1000, so drop it.

**`statuses[]=idle,terminated`.** To filter on two statuses, repeat the parameter. Its type is `BetaManagedAgentsSessionThreadStatus`, with the values `"running"`, `"idle"`, `"rescheduling"` and `"terminated"`. Leaving the filter off would return threads of every status.

**`page=2`.** The `page` parameter is not a page number. It takes the opaque cursor that a previous response returned in `next_page`, and it moves forward only. Omit it on the first call, then pass each `next_page` until the value is null.

The corrected first call:

```bash
curl -G $BASE/v1/sessions/$SESSION_ID/threads \
    -d 'statuses[]=idle' \
    -d 'statuses[]=terminated' \
    -H 'anthropic-version: 2026-10-21' \
    -H 'anthropic-beta: managed-agents-2026-04-01' \
    -H "Authorization: Bearer $(gcloud auth application-default print-access-token)"
```